A concert-ticketing site answers a very large volume of fan questions with Claude Sonnet 5.5 on the Claude API. Because the upgrade to Claude Sonnet 5.6 looks small, the developer schedules a single cutover of all requests on the morning of a major sale.

The upgrade does take fewer steps from Claude Sonnet 5.5 than from other starting models, and the price per token is the same. One step is listed only for this starting model, though: heavy traffic on the Claude API moves gradually. The developer tests in a development environment first, then shifts requests to `claude-sonnet-5-6` in stages.

The Messages API code still needs changes. On Claude Sonnet 5.6, thinking can't be disabled, edits to earlier turns return errors by default, and the default effort is `medium` instead of `high`.